**Q: I heard `post-session` hooks carry on after a Claude Code self-hosted runner is force-exited. So my Kubernetes pods are safe?**

That survival applies to a bare host where an init process adopts orphans. In the Kubernetes and Docker Compose container recipes, the runner is the container's PID 1, so its exit ends the container. Under systemd's default `KillMode=control-group`, the cgroup-wide kill reaches the hook as well.

In both setups, treat a forced exit, triggered by a `SIGTERM` while the runner is already draining, as fatal to a running `post-session` hook. Rely on the grace period instead: size `terminationGracePeriodSeconds` on Kubernetes or `stop_grace_period` in Docker Compose to cover the whole drain, the runner's graceful shutdown. Self-hosted environments are in public beta on Team and Enterprise plans.